The MailerLite listing in the Claude marketplace names 24 tools. They fall into three areas of email marketing work: subscribers (including imports), campaigns and groups. Nine tools concern subscribers and imports, such as `add_subscriber` and `get_single_import`. Eight concern campaigns, such as `create_campaign`, and the remaining seven concern groups, such as `list_groups`.